**Q: A friend in another department sees plugins in Claude that aren't in my catalog at all. Same company, same Enterprise plan. Is my account broken?**

That difference can be intentional. On Enterprise plans, an admin may customize which plugins are available to each group, so the catalog you see can differ from what colleagues in other groups see. Your friend's group may have been given plugins that yours wasn't.

The plugins assigned to your group aren't limited to one place. They appear in chat, in Cowork, and in Claude Code sessions that are signed in with the same Claude account.